**We only send `status: "running"` results in some `/v1/messages` calls, and others just use the wait tool. Do both kinds get the same data handling treatment?**

Yes. Either trait puts a `/v1/messages` request under the data handling terms for async tools, the Messages API feature that lets Claude keep working while a slow tool runs. One trait is using the wait tool, which Claude calls when it has nothing to do until a result arrives. The other is carrying a `tool_result` block with `status: "running"`.

The terms are the same for both. Such a request is eligible for zero data retention (ZDR), with restrictions for Covered Models, and it is not eligible for HIPAA. ZDR eligibility doesn't hold on a message thread, because message threads aren't ZDR eligible.